**Numbers for a worksheet, not a sentence**

Lucía builds a maths worksheet generator. When she asks Claude for prime numbers, she needs an array that her code can drop into a table, and her project already defines its data shapes with Zod.

Structured outputs in the Anthropic TypeScript SDK handle this. She imports `zodOutputFormat` from `@anthropic-ai/sdk/helpers/zod` and `z` from `zod/v4`, describes the shape as a Zod object, and calls `client.messages.parse()` with the schema wrapped in `zodOutputFormat` under `output_config.format`. The response is validated and parsed using Zod, and the result is on `message.parsed_output`.

```ts
import { zodOutputFormat } from '@anthropic-ai/sdk/helpers/zod';
import Anthropic from '@anthropic-ai/sdk';
import { z } from 'zod/v4';

const client = new Anthropic();

const NumbersResponse = z.object({
  primes: z.array(z.number()),
});

const message = await client.messages.parse({
  model: 'claude-sonnet-5-6',
  max_tokens: 1024,
  messages: [{ role: 'user', content: 'What are the first 3 prime numbers?' }],
  output_config: {
    format: zodOutputFormat(NumbersResponse),
  },
});

console.log(message.parsed_output?.primes); // [2, 3, 5]
```